**Does the output stand alone, and does it parse?**

Two questions matter when evaluating a prompt that asks Claude for Python, JSON, or a regular expression. Did the response consist solely of the format that was requested, free of explanatory text? Can the response be parsed or compiled without failing? The first question is known as format compliance and the second as valid syntax. Both belong to the code grader in code-based grading.